A lecturer posts an online quiz of multiple-choice questions before the midterm and is puzzled when the students who use it barely outscore the rest. Jeff Rubin, Chief Digital Officer and a longtime teacher at Syracuse University, hit the same result during the university's Claude rollout, according to Anthropic's case study. His first practice exam used multiple-choice questions, and students who took it scored only marginally above average. He consulted experts at Syracuse's School of Education, who gave him the reason: multiple choice wasn't testing recall. Students were clicking through the answers without engaging with the material. That diagnosis led Rubin to redesign the assessment so that students had to type their own answers for Claude to grade.